**Amazon Bedrock: Claude features it does not support**

Amazon Bedrock serves Claude with a long list of gaps. Four server-side tools are absent: web search, web fetch, code execution and the advisor tool. The orchestration features missing are Agent Skills (Messages API), programmatic tool calling, the MCP connector and self-hosted sandboxes. Three endpoints are unavailable: Message Batches, the Files API and the Models API. Bedrock also has no message threads, no `inference_geo` data residency and no OpenTelemetry API spans. Code that depends on any of these must use the first-party Claude API surface or take a different approach.